**Is nulling out Claude Tag settings a harmless cleanup?**

*Q: I'm tidying up old Slack channel overrides by setting them to `null`. Removing config can only make Claude do less, can't it?*

A: It can make Claude do more. In the Claude Tag API (beta, Claude Enterprise organizations only), `null` makes a channel or workspace inherit the setting again, and the inherited value may be more permissive than the one you removed. Two cases need attention. Clearing a stored `false`, such as `enabled` set to `false`, can turn Claude on. Clearing a guest policy of `restrict`, which keeps Claude from answering while a Slack guest is present, can let it answer with a guest in the channel. Check what would be inherited before you clear either one.